**Limit or guideline: two token controls for Claude agents**

*One setting that guarantees a stop, one that keeps a long agent run on pace. What are they?*

The guaranteed stop is `max_tokens`, a hard limit on thinking and text combined for a Claude API request. Two cautions apply: a value that is too low cuts the answer off, and in a tool loop every request has its own `max_tokens`, so it doesn't total across the run. The pacing tool is a task budget, which informs Claude of the number of tokens that the agent loop has. Treat it as a target. It is not a cap, so don't rely on it as an enforced ceiling.